No existing version of a Claude Managed Agents agent can be altered, because the agent object is immutable per version. A team that wants different instructions gets them in a fresh version instead, and reads that version's number from the `version` property of the object that comes back. From PHP (SDK 1.0.0 or later), the new system prompt is submitted along with the agent's ID and version through `$client->beta->agents->update()`.

```php
$updatedAgent = $client->beta->agents->update(
    $agent->id,
    version: $agent->version,
    system: 'You are a helpful coding agent. Always write tests.',
);
$newVersion = $updatedAgent->version;
```